**Keeping a shared skill current from Git**

Mei leads a documentation team whose style-guide skill lives in a Git repository with one `SKILL.md` at its root. Writers are supposed to pull updates by hand, and half of them work from stale copies.

A Claude Code SessionStart hook, which runs when a session starts or resumes, can sync the repository and then ask for a skill re-scan:

```bash
#!/bin/bash

git -C ~/.claude/skills/team-skills pull --quiet 2>/dev/null || \
  git -c protocol.file.allow=never clone --quiet https://git.example.com/your-org/team-skills.git ~/.claude/skills/team-skills

echo '{"hookSpecificOutput": {"hookEventName": "SessionStart", "reloadSkills": true}}'
```

The script tries a pull and falls back to a clone if the pull fails. The final line returns `reloadSkills`, so Claude Code re-scans skill and command directories after the hooks complete and the skill is usable in that session.

The URL is a placeholder that Mei replaces with her repository's HTTPS or SSH URL. A folder path won't work, because `protocol.file.allow=never` prevents cloning from one.